Claude in Chrome lets Claude control browser actions from Claude Desktop, in Chat, Claude Cowork, and Claude Code. When a chat, task, or session touches a website, Claude can open the browser directly in Chrome and do the work there, clicking, typing, and filling out forms the way a person would. The user does not have to switch windows. The extension is available on paid plans and has to be connected in the desktop app's Settings first. It remains risky because Claude acts on websites on the user's behalf.